"Claude working inside the controls of one of the world’s largest financial institutions is what we are building toward," Anthropic wrote on November 9, 2026. By Anthropic's account, that institution's requests are shaping what Anthropic builds for other regulated institutions. Its use of Claude had widened over the previous year, starting in software engineering and reaching cyber defense and tools for financial advisors. The institution is JPMorganChase.